An office lobby screen shows a one-line greeting that mentions the weather. The TypeScript job behind it logged the whole object it got back from Claude, and the developer needs just the words.

In Anthropic's TypeScript SDK, awaiting the beta tool runner, `client.beta.messages.toolRunner()`, resolves to the final message, with the runner executing any tool calls along the way. The text sits in that message's `content` blocks. The code walks through them and reads `block.text` from those whose `type` is `"text"`.

```typescript
const finalMessage = await client.beta.messages.toolRunner({
  model: "claude-opus-5-6",
  max_tokens: 1024,
  tools: [getWeatherTool],
  messages: [{ role: "user", content: "What's the weather like in Paris?" }]
});

for (const block of finalMessage.content) {
  if (block.type === "text") {
    console.log(block.text);
  }
}
```

Here `client` is `new Anthropic()`, and `getWeatherTool` is a tool defined with `betaZodTool()` or `betaTool()`.